**What Each Grader Misses When Evaluating a Claude App**

Choosing a grader is partly a matter of knowing where it falls short. An eval of a Claude-powered application has four methods available. In rough order of rising cost they are the programmatic check, pairwise blind comparison, the model-graded pointwise rubric and the human spot-check. The sound choice is the least expensive method that truly measures the property in question, and that turns on whether outputs are constrained or open-ended.

For a Claude agent that edits files or calls APIs, a programmatic check of the end state cannot see taste. Readability, minimality and the quality of a PR description escape it, so a model judge is reserved for those dimensions. Reading the agent's transcript for "did it say the right things" is the weakest signal. Transcript grading belongs only on process guardrails, for instance that the agent asked before deleting or did not leak a secret.

A pairwise judge, which compares two outputs for one input, has a structural gap. It looks at one case at a time, so it cannot notice mode collapse, where outputs across many cases converge on one style. A story generator could open every tale the same way while each tale still scores "better than baseline". Where that risk exists, the judge needs a companion programmatic or set-level diversity metric.

Model grading in general depends on criteria that someone can state. Whether a legal brief demonstrates sound reasoning is hard to put into a rubric, and there a small curated subset graded by hand may be worth more than a hundred model-graded examples. Human grading has its own limit, which is that the eval can run only as often as a person can do the grading.